# How to start a browser use session in Python and read the first response

This walkthrough uses the Python SDK and the Claude API's browser use tool, which lets Claude act on webpages in a browser that your application operates.

**1. Declare the toolset and give Claude a web task.** Put the `browser_toolset_20260801` entry in `tools`, adding any other tools you need, and write a user message that involves webpages.

```python
client = anthropic.Anthropic()

response = client.messages.create(
    model="claude-opus-5-6",
    max_tokens=2048,
    tools=[{"type": "browser_toolset_20260801"}],
    messages=[
        {
            "role": "user",
            "content": "Open example.com/docs and tell me how to get started.",
        }
    ],
)
```

**2. Learn the shape of a call.** Each browser operation arrives as a `tool_use` block for one member tool, meaning one of the individual tools in the toolset:

```json
{
  "type": "tool_use",
  "id": "toolu_01NRLabsLyVHZPKxbKvkfSMn",
  "name": "navigate",
  "toolset_name": "browser",
  "input": { "url": "https://example.com/docs" }
}
```

The operation is identified by `name`. The marker `"toolset_name": "browser"` appears on every such block. Inside `input` you find that member's own parameters and nothing else, so do not look for an `action` field.

**3. Walk the whole content list.** Code that picks out a single `tool_use` block will miss calls, because a turn can hold several. Loop over all of `response.content` and run the calls one at a time in the order given. Later calls usually rely on earlier ones: a `read_page` that follows a `navigate` needs the page to have been opened first.

**4. Send everything back together.** Build a new `user` message with one `tool_result` for each block. Set `tool_use_id` to the block's `id` and repeat the block's `toolset_name` on the result. The API rejects the next request if any call is left unanswered.